Sending and receiving faxes from Claude is possible through a plugin in the Claude marketplace. The fax service it supplies is cloud-based and, in the words of its listing, secure, with documents transmitted without a fax machine. Both directions are covered, so a person can send a document out and look at the faxes that have come in. The plugin that does this is named Fax.Plus.